The `/draft-offer` skill in Anthropic's HR plugin recommends personalizing the offer letter it drafts for a new hire. Its suggested method is to "Reference something from the interview process to make it warm." Personalization is the third and last tip the skill lists, after including total compensation and being specific about equity.